`terraform state rm` is the command to run first, on each resource, when you want to keep a Claude Enterprise Frontier Safeguards (EFS) S3 bucket, its settings, its policy and its KMS key but no longer manage them with Terraform. These resources are marked `prevent_destroy`, so Terraform rejects plans that delete or replace them, `terraform destroy` included. That protection lasts only while their blocks remain in the file; remove a block and the next apply destroys what it described.